**A supplier just sent us an agreement in German. If I drop it into /review-contract, does it quietly translate the thing into English first?**

It isn't meant to. The /review-contract skill in Anthropic's Legal Productivity Plugin tells Claude that when a contract is in a language other than English, it should point this out and ask which you want: a translation, or a review in the original language. The choice is left to you. Language and jurisdiction are separate matters here. The plugin's README warns that its default playbook examples reflect U.S. legal positions and jurisdictions (Delaware, New York, California). If you operate under another legal system, it says you must customize the playbook in `.claude/legal.local.md` before relying on the analysis.